**Seeing which plugin skipped a mod's hook in Claude Code**

When one of a user's mod hooks is skipped by a plugin that runs ahead of it, the transcript now identifies the plugin and the event involved in a line of its own. Predictions about where a mod's hooks would run, on the other hand, are gone. Claude Code 2.1.304 made both changes, and the command that lost those predictive notes is this one:

```
claude plugin validate
```